**Reported `list_cost` and the exact amount behind it**

`list_cost` values on a Claude Managed Agents session (beta) and on its events are whole cents, each rounded to the nearest cent. They report the session's consumption at public list rates. Budget enforcement does not rely on these rounded values; it works from the exact, unrounded list cost. A reported number may consequently sit as much as half a cent above or below the amount being enforced. Java and PHP spell the field `listCost`, and C# and Go spell it `ListCost`.